Jonas, a sales engineer, has a half-finished set of instructions that teaches Claude to draft demo scripts. It's full of typos and untested ideas, and he hesitates to add it to his work account in case teammates stumble on it and start relying on a rough draft.

He can upload it as a custom skill in Claude, which is a workflow he packages as a ZIP file and adds in Customize > Skills. Custom skills that you upload aren't visible to colleagues until you share them, so Jonas can test and refine his first.

Admins have a limited view. They can see the skill's name and its sharing status, but not its files. When the draft is ready, Jonas can share the skill with colleagues if his organization is on a Team or Enterprise plan.